**Claude Code 2.1.336: base URLs and GovCloud endpoints**

Claude Code 2.1.336 made two changes to provider connections, both scoped to organizations managed in Anthropic's Enterprise Admin Console. It added support for a base URL on connections to four providers: Amazon Bedrock, Mantle, Google Cloud's Agent Platform and Microsoft Foundry. It also changed Amazon Bedrock connections in AWS GovCloud so that, when they have no base URL, they use the FIPS endpoints.